**One bad schema hides every tool in an MCP App view**

If all of a view's app tools vanish for Claude and the view replies to `tools/list` with an error, look at each tool's `inputSchema`. A view is the rendered UI of an MCP App, and app tools are the actions it registers. Copying a schema from a server tool is one way to trigger this:

```ts
// Plain object: accepted by server tools, not convertible in the view
{ name: z.string() }
```

Hand-written JSON Schema fails the same way, because `app.registerTool` needs a schema library's schema object. To keep your own JSON Schema, use the `onlisttools` and `oncalltool` handlers.